# True or false: five claims about managing Claude Enterprise members by API

Each claim concerns the Admin API as used by a Claude Enterprise organization.

**1. A sufficiently privileged key can promote someone to `owner`.**
False. Invites and role updates can set only `user` or `managed`. The administrative roles, `owner`, `membership_admin` and `primary_owner`, are given out in claude.ai organization settings. Their holders are off limits to the API as well: it cannot change them or remove them.

**2. The `write:members` scope is enough to invite someone as `managed`.**
False. A managed member draws permissions from the custom roles attached to their groups, so assigning that role requires `write:rbac_groups` on top of `write:members`.

**3. Fixing a typo in an invited address means starting over.**
True. A pending invitation's email address or role is changed by withdrawing it and creating a replacement. Withdrawal is possible only while the status is `pending`; an `accepted` or `expired` invite cannot be withdrawn.

**4. The invite request can name the seat tier.**
False. The create-invite endpoint has no seat or tier parameter. Where the plan uses a finite pool of purchased seats, the seat is picked automatically from the lowest tier that still has room. If the pool has nothing free, the request fails with a 400 error and no seat is purchased.

**5. A limit of 50 always yields at most 50 results.**
False. In an SDK loop, `limit` controls how many items each page holds, and the SDK keeps fetching pages while you iterate. The `ant` CLI's `--limit` does cap the total for member and invite lists, yet for group and role lists it sets only the page size.